**Draining a backlog of MCP events**

A polling client that has fallen behind catches up by calling again right away with the newest cursor, skipping the recommended delay. Once the backlog is gone, it returns to waiting the number of milliseconds given in `nextPollMs`. The response field that selects between these behaviors is `hasMore`. SEP-3415 (MCP Events extension, Final, created 2026-10-05) makes the immediate `events/poll` call a SHOULD for `true`, and `false` calls for the wait.

```jsonc
{ "hasMore": true,  "nextPollMs": 30000 } // excerpt: poll again now
{ "hasMore": false, "nextPollMs": 30000 } // excerpt: wait 30000 ms
```